**Q: My cash forecasts look fine and then turn out too rosy. What does cash-flow-snapshot think usually causes that, and what does it do about it?**

The cash-flow-snapshot skill in Anthropic's small-business plugin says the most common reason a cash forecast is quietly wrong is card spend that has been made but not yet coded into the books.

It therefore has Claude pull outstanding card transactions and unsubmitted expenses from Ramp and add them as a known outflow, even where they have no ledger entry yet. Claude also states what was added and where it came from, as in the skill's example:

```
Outflows include USD 4,180 in card spend from Ramp that hasn't hit QuickBooks
yet. Without it this forecast would be about USD 4k optimistic.
```

The skill says that sentence is often the single most useful line in the output.